Step 0 of Anthropic's `k12-check-for-understanding` skill is called Route, and it is done silently. For a math request it makes reading `references/math.md` mandatory, and it calls designing items without that file a critical failure. The same step checks whether Learning Commons Knowledge Graph tools, such as `find_standard_statement`, are available. The answer decides how Step 2 grounds the check in the standard, though the skill works fully without those tools.